**Q: I reused my list of four code execution error codes for bash results, and a reviewer says it's incomplete. What did I miss?**

You missed `output_file_too_large`. In a Claude Messages API response, a `bash_code_execution_tool_result_error` has five possible `error_code` values: `invalid_tool_input`, `unavailable`, `too_many_requests`, `execution_time_exceeded`, and `output_file_too_large`. The first four are the same codes that `code_execution_tool_result_error` uses, which is why your list looked complete. The fifth is listed for the bash error but not for the plain code execution error. You will find this error object as the `content` of a `bash_code_execution_tool_result` block, in the place where a `bash_code_execution_result` would otherwise appear.